**Who runs the sandbox and the agent loop?**

A team building a stateful, tool-using agent can leave the sandbox, tool execution, and context management to Anthropic, or it can take charge of the agent loop and deployment itself. Leaving that work to Anthropic means using the hosted runtime called Claude Managed Agents. Needing full control of the loop and of how the agent is deployed points to a different product, the Claude Agent SDK.